"Wrong meeting password" (Error 3004) can appear in the Zoom Meeting SDK for Web even when the password seems correct. The troubleshooting guide in the Zoom plugin from Anthropic's knowledge-work-plugins repository names three causes: space or encoding issues in the password, a password that changed after it was obtained, and direct use of the URL-encoded password. Its solution is to extract the password from the invite link's `pwd` parameter:

```javascript
// Extract password correctly from invite link
const url = new URL(inviteLink);
const password = url.searchParams.get('pwd');
```